Background, art, fonts and copywriting are the asset layers that a system of AI agents generates and evaluates, drawing on data from ads that succeeded in the past. This end-to-end agent system was the starting point for Advolve, which first focused on static creative assets and copywriting. Co-founder João Sobreira described that first stage in Anthropic's case study on Advolve's use of Claude.